**Q: Two buttons per row in the tres-recon-gaps dashboard. Difference?**

They copy different prompts. In the HTML dashboard of the tres-recon-gaps skill (TRES Finance plugin for Claude Code), the Actions column of every row holds two buttons side by side:

- **↳ Plug**, with a blue outline, copies a ready-to-paste prompt for a one-time plug of that reconciliation gap.
- **⟳ Auto-fill**, with a purple outline, copies a ready-to-paste prompt for a gap-fill rule.

Plug is therefore the one-off option, while Auto-fill asks for a rule with a daily interval. Neither button changes anything by itself, because the page makes no HTTP requests. The user pastes the copied prompt into the Claude chat, and Claude carries out the change.